**Q: I'd rather toggle my Claude Code hook from a JSON setting than from an empty marker file. Is there a known pattern?**

The hook-development skill in the plugin-dev plugin calls this configuration-based activation:

```bash
#!/bin/bash
# Check configuration for activation
CONFIG_FILE="$CLAUDE_PROJECT_DIR/.claude/plugin-config.json"

if [ -f "$CONFIG_FILE" ]; then
  enabled=$(jq -r '.strictMode // false' "$CONFIG_FILE")
  if [ "$enabled" != "true" ]; then
    exit 0  # Not enabled, skip
  fi
fi

# Enabled, run hook logic
input=$(cat)
# ... hook logic ...
```

If the config file exists, `jq` reads its `strictMode` value, falling back to `false`. Any value other than "true" makes the script run `exit 0` and skip its work; otherwise the hook logic runs. The check sits inside the `[ -f "$CONFIG_FILE" ]` test, so when the file is missing, the script also goes on to the hook logic.